A homework-help site handles a flood of searches every evening on thin margins. Its backend developer, Yusuf, has drafted a plan that stacks keyword indexes and a scoring service on top of vector search, and he wonders whether all of it is needed.

Probably not at first. The Claude Cookbook guide "Enhancing RAG with contextual retrieval" (September 13, 2024) recommends contextual embeddings alone for high-volume, cost-sensitive use. Adding context to each chunk before embedding costs money only at ingestion, and the guide says it gives the best performance-to-cost ratio for most production RAG systems. It scored 92% Pass@10 (correct chunk in the top ten results) on the guide's codebase dataset.

Yusuf can add hybrid BM25 search or reranking later, if an extra 2-3 percentage points of precision justify Elasticsearch infrastructure for the former or per-query costs for the latter.